**All six `error_code` values of the code execution tool**

The code execution tool in the Claude API defines six error codes across its two sub-tools, bash (`bash_code_execution`) and text editor (`text_editor_code_execution`).

| Code | Returned by |
| --- | --- |
| `unavailable` | either |
| `execution_time_exceeded` | either |
| `invalid_tool_input` | either |
| `too_many_requests` | either |
| `output_file_too_large` | bash only |
| `file_not_found` | text editor only |

`output_file_too_large` means command output exceeded the maximum size. `file_not_found` means a view or edit targeted a file that doesn't exist.